Shared channels are a special case for Claude Tag Bundles, the named sets of access (connectors, repositories, plugins, credentials, domains) that Claude uses in Slack. Once a channel is shared with another workspace, the Bundles that apply in that channel change. Account for this when attaching Bundles through the Claude Tag API, which is in beta and available to Claude Enterprise organizations only.